To give a new plugin its name, display name, description, or version string in a Claude Enterprise organization, edit the files you upload. The Plugins API derives `name`, `display_name`, `description`, and `manifest_version` from them, and the request form has no fields for those values. What the form does accept is the content in `files[]`, plus two optional entries: `marketplace_id` and `release_notes` (5,000 characters at most, visible in claude.ai's version history and returned on the version). They travel as `multipart/form-data` to `POST /v1/organizations/plugins`.